A vending-machine restocking agent carries a very long, fixed set of routing instructions and then loops through tool calls, its history changing in ways the developer cannot fully predict. The priority is that the big fixed part stays reusable whatever happens later in the loop.

The most robust prompt caching setup on the Claude API uses two breakpoints. An explicit `cache_control` marker goes on the last block of the static system prefix, and the top-level `cache_control` field adds automatic caching for the growing conversation tail, where automatic caching is available.

```json
{
  "cache_control": {"type": "ephemeral"},
  "system": [
    {"type": "text", "text": "<routing instructions>", "cache_control": {"type": "ephemeral"}}
  ],
  "messages": [...]
}
```

The explicit marker gives the expensive shared part a guaranteed read point regardless of changes in `messages`. It also covers the tool definitions, which render before `system`. If the 1-hour lifetime is wanted, `ttl: "1h"` goes on both.